**No invoice after light Claude API usage**

A customer who made only a little use of the Claude API may wait for an invoice that never comes. If the total was, say, $0.30, it is carried forward and appears on the next invoice as an applied balance. The cause is the billing system's minimum charge: invoices that come to less than $0.50 aren't charged separately.